Over several months, a platform team led by Arjun has defined many agents for Claude Code, and each one has a long, careful description of what it is for. After a teammate adds another batch, this warning appears:

```
Agent descriptions are over the 15.0k-token limit
```

Arjun first suspects a server fault. It is a configuration warning: Claude Code has a limit of 15.0k tokens on agent descriptions, and it shows this text when the descriptions exceed that limit. The warning therefore points at what the team wrote for its agents, so the agent descriptions are what Arjun reviews, with 15.0k tokens as the figure that they have gone over.